`cold-start-interview` is the setup skill of the litigation-legal plugin in Anthropic's GitHub repository anthropics/claude-for-legal. A user runs it as a slash command:

```
/cold-start-interview
```

The skill interviews the user about risk calibration, the dispute landscape and house style, then writes the answers into the practice profile, a file named CLAUDE.md. It has three intended uses: a fresh install of the plugin, setting up or redoing the practice profile, and re-checking which integrations are available.